Planning a sprint, the owner of a school-timetable builder budgets two collection jobs: one batch of sessions for offline comparison, and a second, larger batch for testing against the live Claude API. The goal is to learn why Claude Fable 5.1 drops reasoning in long chats.

One modest batch covers both jobs. For a preserved-thinking migration, which fixes history edits that invalidate earlier `thinking` blocks, ten to thirty normal conversations are enough. They are first diffed request by request to locate changes to the `system` prompt, `tools` or earlier messages. The same captures then become the test slice that is replayed to obtain the API's own diagnosis.

Replays are billed at the model's normal rates. The replay script, `drop_block_probe.py`, works only against the first-party Claude API and cannot replay captures taken on Amazon Bedrock or Google Cloud Vertex AI.